**Queue supervisors in the Zoom Contact Center API: which endpoints?**

Three operations cover them, according to the Contact Center endpoint inventory in the partner-built Zoom plugin for Claude. Two share the path `/contact_center/queues/{queueId}/supervisors`, where GET lists the queue's supervisors (operation ID `getQueueSupervisors`) and POST assigns supervisors to the queue (`assignQueueSupervisors`). The third unassigns a single supervisor, identified by user ID in the path, and its operation ID is `deleteQueueSupervisor`.

```
GET    /contact_center/queues/{queueId}/supervisors
POST   /contact_center/queues/{queueId}/supervisors
DELETE /contact_center/queues/{queueId}/supervisors/{userId}
```

All three paths sit under the base URL `https://api.zoom.us/v2`.